**Q: I'm new to building with LLMs. Is there an Anthropic example that sends different kinds of customer messages to different prompts, instead of using one giant prompt for everything?**

Yes. The Claude Cookbook recipe "Basic workflows", published December 19, 2024, shows this in Python under the name routing, a workflow that dynamically selects a specialized LLM path based on characteristics of the input. Its example handles customer support tickets. A first LLM call analyzes the content of a ticket and picks the appropriate team (billing, technical, account or product). A second call then answers the ticket with that team's own prompt. The recipe also covers prompt-chaining and parallelization. Use it to learn the pattern, because it is a sample implementation meant to demonstrate the concept and is not production code.